**My prompts aren't changing at all when I go from Claude Haiku 4.5 to Claude Haiku 5.5, so I planned to keep my output limit and monthly forecast as they are. Any reason not to?**

Yes: unchanged text doesn't mean unchanged token counts. Claude Haiku 5.5 has a newer tokenizer, under which the same text counts as approximately 30 percent more tokens than on Claude Haiku 4.5. Do three things during the move:

1. Recount the tokens in your prompts. The increase depends on the content, so measure your own text.
2. Review `max_tokens`, the output cap. Old values remain valid, but thinking tokens count toward it, and a small limit can stop after a `thinking` block before any text appears.
3. Rebuild the cost forecast from the new counts.